Halfway through reviewing for a quiz, an animation student realizes he has four similar-sounding words in his notebook, all starting with D, and no memory of which lesson covered which. He wants to revisit the right one without replaying everything.

He is taking the Claude Academy course "AI Fluency for creative work", which pairs the four terms across two sections. "The Inner Loop" has the lesson "Description and Discernment". "The Outer Loop", which comes next, has the lesson "Delegation and Diligence". To review Discernment or Description, he opens The Inner Loop. Diligence and Delegation are found in The Outer Loop. Both sections follow the lesson "The 4D Framework" in the course outline.